A research fellow sets up on a new laptop, describes his investigational drug to Claude and reaches the stage that searches for similar trials. The search cannot run because a server connection that the workflow depends on is missing.

The clinical-trial-protocol skill in Anthropic's `anthropics/healthcare` repository includes error-handling requirements for this case. If the MCP server is unavailable, the skill tells Claude to explain how to install it, and the fellow can retry afterward. Installation is necessary because the server is required for protocol research in Step 1 and no fallback exists. More generally, whenever a step fails, Claude is to give the user the option to retry or exit. All progress is saved automatically in waypoints, the files in the `waypoints/` directory, so his earlier work remains.